After a migration, a Zoom Phone integration may find that data fields have disappeared. Diagnosis involves seeing whether the webhook processor supports `call_element_id` fields, whether requests still go to legacy call log URLs through an old endpoint path, and whether the code looks for nothing but the old `call_logs` and `call_path` fields. Those three checks make up the "Data fields missing after migration" entry of the Phone troubleshooting guide in the Zoom Plugin, a partner-built Claude plugin.